# Questions and answers: what survives `allowManagedPermissionRulesOnly`

The managed Claude Code setting `allowManagedPermissionRulesOnly` limits permission rules from user, project, local and `--settings` files and from `--allowedTools`. These answers sort out what keeps working when it is `true`.

**Does `--disallowedTools` still work?**
Yes. Those rules, like the `deny` and `ask` rules of the current session, keep applying because they restrict and cannot enlarge what the managed rules grant. A settings reload in the middle of a session doesn't remove them. Before v2.1.257, the first reload did drop them.

**What happens to parent settings from a host that embeds Claude Code?**
They count as part of the managed tier. Their `deny` and `ask` rules are kept, except `Read` and `Edit` rules whose pattern opens with `!`. Their `allow` rules and `additionalDirectories` are dropped. Regardless of this key, a host's `!` rule cannot carve paths out of the managed rules.

**Can a skill still grant tools through `allowed-tools` frontmatter?**
That depends on its origin. Starting with v2.1.282, Claude Code ignores the field in skills and `.claude/commands/` files found in a repository's `.claude/` directory, in an `--add-dir` directory, in `~/.claude/commands/` and `~/.claude/skills/` (skills synced from claude.ai among them), and in plugins that a `.claude-plugin` manifest declares inside `~/.claude/skills/` or the project's `.claude/skills/`. Version v2.1.284 extends this to plugins installed from a marketplace or synced from claude.ai, leaving out exempt sources.

**Do any skills reliably keep `allowed-tools`?**
Two groups do: skills supplied by managed settings and bundled skills.

**Is `disallowed-tools` ignored as well?**
No. A skill's `disallowed-tools` frontmatter remains in effect with the key on.